Not every logged update to a Claude chat sync source alters its setup. Re-syncing the same resource, or refreshing only its metadata, leaves the stored configuration as it was, whereas changing a sync setting such as a path filter modifies it. The Claude Compliance API activity feed separates these cases with a boolean named `config_changed`, which is false for the re-sync and the metadata-only refresh. The flag belongs to the `claude_chat_sync_source_updated` activity from `GET /v1/compliance/activities`, and it may be missing or null.

```json
{
  "type": "claude_chat_sync_source_updated",
  "config_changed": false
}
```